**Can colleagues still open a departed user's Claude projects?**

No single yes or no answers whether remaining members can reach the projects of someone removed from a Claude Team or Enterprise organization. Some of that person's projects may stay available while others become inaccessible. Suppose a removed member had one project shared with everyone in the organization and another kept private: colleagues can still get to the first and cannot get to the second. The deciding factor in each case is the project's visibility settings.